`defer_loading` marks a tool in the Claude API for on-demand loading through tool search, and it doesn't belong on the tool search tool itself. When the field is `true` on every tool, the search tool included, the API returns a 400 error: "At least one tool must have defer_loading=false. All tools cannot be deferred." Deleting the field from the search tool's entry fixes the request, leaving only a type and a name:

```json
{
  "type": "tool_search_tool_regex_20251119",
  "name": "tool_search_tool_regex"
}
```